"Require admin approval" is an approval mode for organization discovery in the Claude Console, the feature through which people signing up with a business email address can join their company's organization. With this mode, an admin reviews and approves each join request individually, and nobody is added until an admin approves. The requester can choose to continue with a personal account until the request is approved or denied. Organization discovery is unavailable when single sign-on (SSO) is enabled.